`next_page` is the cursor returned by the Admin API's group and custom-role lists for Claude Enterprise. It is opaque, so the value is passed along unchanged as the `page` parameter of the following request. Paging ends when `next_page` is `null`. Member and invite lists work differently, using ID-based pagination with `before_id` or `after_id`.